**`usage.input_tokens` and `usage.output_tokens` in a Claude Managed Agents session**

`input_tokens` and `output_tokens` are two optional int64 numbers in the `usage` object of a Claude Managed Agents (beta) session, the object returned by Create Session (`POST /v1/sessions`). `input_tokens` is the total of input tokens consumed across all turns. `output_tokens` is the total of output tokens generated across all turns. Each value covers the whole session so far, and the documented response shows both at zero:

```json
"input_tokens": 0,
"output_tokens": 0
```